**Q: I heard modernize-assess in the code-modernization plugin saves the architecture diagram as its own file, separate from the written assessment. True?**

True. Alongside `ASSESSMENT.md`, the command has Claude write `analysis/$system/ARCHITECTURE.mmd`, where `$system` is the name of the system being assessed. The file holds the domain diagram produced by the legacy-analyst subagent. During the deep-analysis step, that subagent is asked to map the 5–12 major functional domains of the code and return a Mermaid `graph TD` of them, clustered with `subgraph` and limited to about 40 edges. The Architecture at a Glance part of `ASSESSMENT.md` contains the domain table and refers to the diagram.